You ran `cargo add anthropic` to call the Claude API, and the version Cargo chose begins with 0.0. That outcome points to an old Rust toolchain or an old `rust-version` in the project, and it means you have the community crate instead of Anthropic's official beta SDK. Run `cargo remove anthropic` first. Next, bring the toolchain or `rust-version` up to date, keeping in mind that the official SDK needs Rust 1.94.1 or later plus a C compiler. Only then repeat `cargo add anthropic`.